While updating the review criteria for developers, an HR business partner faces two questions: should skill with AI tools count, and who answers for code that a tool helped write? Satispay, the Italian payment network, settled both when it adopted Claude Code, according to Anthropic's case study. It added AI proficiency to its engineering performance framework. It also made its operating rule explicit: engineers own what lands in the repository. Chief Technology Officer Fabio Rapposelli stated the principle in one sentence: "The model is an accelerator, not an authority." The case study says this cultural work mattered as much as the rollout itself, which put Claude Code on every Satispay engineering laptop in 30 days.